**Network path symlinks in Claude Code**

A network path, for Claude Code's symlink handling, includes a UNC share such as `\\server\share` or a path under `/net` or `/Network`. When a `.claude/rules/` symlink or a `CLAUDE.md` symlink points at one, Claude Code declines to follow the link, and the linked instructions don't load. The reason is that looking up such a path can contact the host it names. Paths beginning with `\\wsl$` are an exception and aren't counted as network paths.